Claude Code network secrets depend on Anthropic's agent proxy to attach a stored key to outgoing requests. The proxy acts after a request has left the session's virtual machine (VM). It adds the key only when the request is going to a host that the user listed. Because the key is added at that later point, it stays outside the VM.